**Glossary: four terms for managing Claude Tag from code**

**Claude Tag API.** The beta API that an organization's automation calls to configure Claude Tag. Availability is limited to Claude Enterprise organizations, and its beta header is `experimental-claude-tag-2026-10-21`. Read-only mode is documented as part of this beta.

**Pipeline.** Whatever scripts or Terraform configuration an organization uses to call the Claude Tag API. A single script counts, and so does a Terraform configuration.

**Read-only mode.** An organization setting that makes the pipeline the main source of Claude's settings. It stops most of the Claude Tag changes that people make by hand in claude.ai and Slack, which helps Claude keep behaving as the pipeline configured it. "Most" is the accurate word: the Claude Tag read-only mode rules list exceptions, so some manual changes still go through.

The mode itself lives outside the API. No endpoint reports whether it is on, and none can switch it. An organization owner turns it on, looks up its state and turns it off in claude.ai, on the **Advanced** tab of Claude Tag's **Slack** page:

```
https://claude.ai/admin-settings/claude-tag/channels/slack?scopeTab=advanced
```

**Claude Tag Bundle.** The thing that gives Claude access to resources such as repositories. Bundles show both sides of read-only mode. A person cannot attach or detach one while the mode is on. A person can still make some other Bundle changes, such as editing what a Bundle holds, so Claude's access can grow through manual edits even with the mode on.